Every month Tomasz, an office manager at an architecture studio, opens an emailed invoice for his team's Claude usage, clicks the payment link and types in the card number. He wants the card charged without his involvement, and he has searched Organization settings > Billing for a switch without finding one.

His studio is on a sales-assisted Claude Enterprise plan, and the payment method settings in Organization settings > Billing apply only to self-serve Enterprise plans. Automatic card payment for future invoices is available, but it is arranged by people: Tomasz contacts his Anthropic account manager, who sets it up with Anthropic's billing team. Before asking, he should check the timing with his finance lead. Under automatic payment the card is charged on the invoice date, not at the end of the payment term, so the money leaves earlier than it may today.